Every sample comment gets a "Risk Level" line in Anthropic's graded Python moderation example for the Claude API, while the category and explanation lines depend on there being something to show. That output comes from the loop around `assess_risk_level`, below. By contrast, a run that shows either "No issues detected." or the categories (joined with `', '.join(violated_categories)`) plus an explanation comes from the loop around `moderate_message`.

```python
for comment in user_comments:
    print(f"\nComment: {comment}")
    risk_level, violated_categories, explanation = assess_risk_level(
        comment, unsafe_categories
    )

    print(f"Risk Level: {risk_level}")
    if violated_categories:
        print(f"Violated Categories: {', '.join(violated_categories)}")
    if explanation:
        print(f"Explanation: {explanation}")
```